Coinversa Pulse is available as a Claude marketplace plugin, but its Hyperliquid data also reaches builders through other channels. The listing says the same data is offered over a REST API and over live WebSocket streams. For builders it adds builder-DEX revenue and user analytics, on top of the trading data that Claude users can query through the plugin.